`POST /services/{id}/integrations` creates an integration on a PagerDuty service. The integration's `integration_key` is the routing key that monitoring systems use for the Events API. The pagerduty-api skill in Anthropic's claude-tag-plugins repository warns that integrations have no list GET, so a service's integrations are read with `GET /services/{id}?include[]=integrations`. The creation body in shorthand, with `name` supplied by the caller:

```
{"integration":{"type":"events_api_v2_inbound_integration","name"}}
```